Marisol coordinates travel for a small dance company that has been invited to perform abroad. She needs a way to get there and a place to stay, and she is tired of keeping an airline tab and a hotel tab open side by side while she works out which combination makes sense.

The lastminute.com listing in the Claude marketplace, at claude.com/marketplace/plugins/lastminute-com, is built for that job. It lets a user search, compare and book three kinds of travel directly through Claude: flights, hotels, and dynamic packages. A dynamic package is a flight and a hotel together, which is the combination Marisol wants. The listing says the searches run across a global network of airlines and hotel suppliers.

To start, she opens the listing page and selects "Add to Claude", which opens in a new tab.